Start building with Claude is the entry point to the Claude Platform docs, found at https://platform.claude.com/docs/en/home. It covers three things a developer does at the outset: choose a model, pick how to build, and install an SDK (software development kit). For the first of these, the latest models are Claude Fable 5.2, Claude Opus 5.6, Claude Sonnet 5.6 and Claude Haiku 5.5.